Claude keeps addressing Rafael as a junior recruiter, though he now leads the hiring team. He wants to read what Claude has stored about him and fix it. His company is among the few Team and Enterprise organizations on Claude's legacy memory experience, where the Manage memory modal displays everything Claude remembers about a user.

To open it, Rafael goes to Settings > Your Claude and selects "Manage" next to Your memory. In the older Settings layout, the path is Settings > Capabilities, then "View and manage memory."

From the modal he can ask Claude to edit the existing summary, for example to correct his title. He can also add custom instructions to Claude's memory by clicking the pencil icon in the lower left corner of the summary and telling Claude what he wants it to remember.